Who can change an MCP tunnel on Claude Platform depends on how it is being changed. A person working in the Claude Console must hold the admin organization role, since organization developers are limited to viewing tunnels there. As for credentials, tunnels are handled differently from workspace resources such as files: they aren't managed with an API key. The credential to use comes from Workload Identity Federation and is a `workspace:manage_tunnels` access token.